Dmitri's Model Context Protocol (MCP) client connects to a mix of servers, some freshly updated and some that nobody has touched in a while. After he added strict validation, replies from the older servers started failing because a field indicating the kind of result was missing.

The field is `resultType`, which MCP specification revision 2026-07-28 made required on all results (SEP-2322). It takes `"complete"` for ordinary results and `"input_required"` for interim results in the multi round-trip request pattern, where a server asks for more information and the client retries the original request with it. Servers on earlier protocol revisions may omit the field, and clients MUST treat those results as `"complete"`. Dmitri relaxes his check so that a missing `resultType` from an earlier-protocol server counts as `"complete"`, while servers he writes for 2026-07-28 always include it.